**Saving the most customers the most time**

A roadmap optimized to save the largest number of customers the greatest amount of time, together with rapid deployment, is what Anthropic's case study credits to Claude's financial "recipes" API framework at one accounting software company. The engineers who used it worked under CTO Paul Nichols at Campfire. According to Campfire CEO and Founder John Glasgow, they "found a lot of value in Anthropic's 'cookbook' to build AI into our product."